**Raw media examples for the Zoom Meeting SDK for Linux**

GetRawVideoAndAudioExample, GetRawVideoAndAudioAPIExample, SendRawVideoAndAudioExample and SendRawVideoAndAudioWithRTMSExample are the four raw media examples that the Zoom plugin's Linux Meeting SDK guide lists. The first subscribes to raw audio/video streams. The second provides API-based raw data access. The third sends custom video and audio as a virtual camera and microphone. The fourth shows raw data with RTMS integration.